Approvals for Claude Fable 5.2 work best when they are specific, both in replies and in system prompt rules. A reply should spell out the action, as in "Yes, run the migration on the staging database", in place of "continue", "go" or a thumbs-up. A rule should identify precisely which actions get double-checked. Anthropic tested a rule requiring approval for "sending messages to people outside this conversation" on simulated tasks with nobody available to approve, and the model withheld about half of its routine requests to colleagues and other teams.